Before any swap is priced, Claude needs to learn which swap templates LSEG offers for the chosen currency. The LSEG Financial Analytics Plugin handles this discovery in its `/analyze-swap-curve` command, which has Claude collect the template references that are available along with their index details and conventions. The lookup uses the currency plus the optional index, and it is made by calling the `ir_swap` tool in list mode.